# Workplace memory in Anthropic's productivity plugin

Workplace requests are often written in shorthand: a first name, an acronym, a one-word label for a deal. The productivity plugin in Anthropic's knowledge-work-plugins GitHub repository addresses this with what it calls workplace memory. The plugin is built primarily for Cowork, Anthropic's agentic desktop application, and works in Claude Code too. Its README states the aim this way: "Claude learns your people, projects, and terminology so it can act like a colleague, not a chatbot." Memory is one of the plugin's three features, alongside task management and a visual dashboard.

Workplace memory has two tiers. The file CLAUDE.md serves as working memory, and a directory named memory/ serves as deep storage. Together they teach Claude the user's shorthand, people, projects and terminology. The system is packaged as a skill called `memory-management`. It is one of two skills in the plugin; the other, `task-management`, handles markdown-based task tracking through a shared TASKS.md file.

According to the README, once memory is populated, Claude decodes the user's shorthand instantly. It illustrates the claim with this exchange:

```
You: ask todd to do the PSR for oracle

Claude: "Ask Todd Martinez (Finance lead) to prepare the Pipeline
         Status Report for the Oracle Systems deal ($2.3M, closing Q2)"
```

Three terse references are resolved in the example. The name "todd" becomes a full person with a role, "PSR" becomes the name of a report, and "oracle" becomes a specific deal with its size and closing quarter. The README sums up the result as "No clarifying questions. No round trips." That outcome is conditional on memory having been populated first.